**We're creating a workspace with External Storage and keep hitting `storage_not_attachable`. The request has more than one storage setting, so how do I tell which one it's complaining about?**

The error names it for you in `field`. When the Claude API's beta Create Workspace endpoint (`POST /v1/organizations/workspaces`) can't attach your External Storage to a setting, it responds with HTTP 400, puts `storage_not_attachable` in `error.details.error_code`, and identifies the setting concerned in `field`. The error's `message` explains why the storage can't be attached there.

Log both values: `field` tells you where the attachment failed and `message` gives the reason. A Workspace's storage settings sit under `inference_data_privacy`, which requires `efs-2026-10-01` in the `anthropic-beta` header.